When Reuben, a line cook, first asked Claude about his fitness, he shared only his step counts. Now he wants his sleep analyzed too, and he has been hunting through Claude's regular app permissions for a way to add it.

In Claude for Android, permissions for Health Connect, Android's centralized platform for health and fitness data, are managed separately from other app permissions. When Claude requests health access, the Health Connect permissions screen appears and lets him choose exactly which data types to share. He can modify those choices at any time at Settings > Apps > Health Connect > App permissions > Claude. There he adds sleep, then asks, "Show me my sleep trends."

Health features are in beta on Pro, Max, and Ultra plans only, require Android 14 or later, and are limited to users in the US. Claude cannot provide medical guidance.